**`CLAUDE_CODE_DISABLE_RESPONSE_COMPRESSION`**

`CLAUDE_CODE_DISABLE_RESPONSE_COMPRESSION` is an environment variable introduced in Claude Code 2.1.331. It makes Claude Code ask for model responses without compression, and it is intended for setups behind a proxy that cuts compressed responses off. The Claude Code changelog attaches a warning: the variable is "not advised yet for self-hosted runners or Remote Control".

```
CLAUDE_CODE_DISABLE_RESPONSE_COMPRESSION
```